**Q: As a patent attorney, I want to know how deep the claim analysis goes in Anthropic's fto-triage skill. How many patents, which claims, and how does it treat non-literal theories?**

The fto-triage skill in the ip-legal plugin of the claude-for-legal repository has Claude select the 2–5 most plausible patents and build a claim-chart first pass against each independent claim, element by element. The order is set: the literal read comes first. Doctrine-of-equivalents issues are flagged separately from that literal read, and indirect or divided infringement is flagged as well. The chart is a first pass prepared ahead of patent counsel review. The skill distinguishes it from a formal freedom-to-operate opinion, which requires a comprehensive search, full claim construction and element-by-element infringement analysis by registered patent counsel.